**Experienced with eval harnesses, and mine always compute the means and totals at the end of a run. Same division of labor in `/claude-api hillclimb`?**

No. In the hill-climbing loop, where you rerun a fixed eval after each change to a Claude app, the runner records raw per-case data such as `grade`, `model` and `usage` in `results.jsonl` and stops there. The report builder does the arithmetic: it recomputes aggregate stats from those rows and derives `trajectory/scores.tsv`, the per-case score grid across rounds.

Cost follows the same idea. The full report viewer derives `cost_usd` from each row's `model` and `usage`. Without the full viewer on disk, you calculate `cost_usd` per row when you report, and it still stays out of the runner.